# Outlook, Word and PowerPoint compared: the December 16, 2026 changes to Claude for Microsoft 365

Anthropic's post "Advancing Claude for Microsoft 365", dated December 16, 2026, brought a different kind of news for each of three applications. For Outlook it was availability, for Word a redesign, and for PowerPoint improved deck building.

| Application | Headline change | Details Anthropic gave |
|---|---|---|
| Outlook | Generally available on all paid plans | Support for recurring meetings was added. |
| Word | Redlining redesigned | Tracked changes are listed in one place, and an expanded sidebar shows edits next to the chat. |
| PowerPoint | Deck building improved | Claude is better at company templates and chart choice, and it can work on several slides at once. |

**Outlook** was the newcomer. It joined Claude for Excel, PowerPoint and Word, and it gained support for meetings that recur.

**Word** received changes to redlining, which means marking edits to a document as tracked changes. Anthropic's stated aim was to make Claude's edits easier to follow, especially for legal teams working on contracts. A user accepts or rejects Claude's tracked changes from a single list, and can ask about any of them because the expanded sidebar places the edits beside the chat.

**PowerPoint** changed in how decks are put together. By Anthropic's account, Claude now follows a company's templates better and is better at picking charts that suit the data. Work on several slides can proceed at the same time, with the first slide that Claude builds acting as the style guide for the remaining ones.